**Claude Code model aliases**

A model alias in Claude Code is a short name that selects a model without an exact version number.

- `opus`: the recommended starting point for most coding and other complex, multi-step work
- `sonnet`: lighter, well-scoped tasks
- `haiku`: the fast and efficient model for simple tasks
- `fable`: your hardest and longest-running tasks
- `best`: the same model as `opus`
- `default`: with the `--model` flag or the `/model` command, reverts to the runtime default for your account